Creating, getting, listing, updating and deleting tasks each have a dedicated tool in xTiles, a plugin offered through the Claude marketplace. Creation goes through `xtiles_create_tasks` and removal through `xtiles_delete_tasks`. Reading is split between `xtiles_get_task` and `xtiles_list_tasks`, and changes use `xtiles_update_task`. That makes five task tools in total, each carrying the `xtiles_` prefix that all of the plugin's tools share.